**Reference: the tools of Kapture Browser Automation, set beside its features**

Kapture Browser Automation, a plugin that lets AI assistants like Claude control web browsers, provides 21 tools. Its marketplace listing names the tools and separately names its key features. The table pairs each feature with the tools whose names correspond to it.

| Listed feature | Tools with corresponding names |
|---|---|
| Navigate and control browser tabs | `list_tabs`, `tab_detail`, `navigate`, `back`, `forward`, `reload`, `show`, `new_tab`, `close` |
| Click, hover, and interact with page elements | `click`, `hover`, `focus`, `blur`, `keypress` |
| Fill forms and input fields | `fill`, `select` |
| Capture screenshots of pages or specific elements | `screenshot` |
| Extract DOM content and query elements | `dom`, `elements`, `elementsFromPoint` |
| Monitor console logs in real time | `console_logs` |

The rows hold nine, five, two, one, three and one tools, which add up to the total of 21.

The upper three rows cover actions taken in the browser: moving between tabs and pages, clicking or hovering over elements, and entering values into forms and input fields. The lower three cover observation. A screenshot can capture a whole page or one specific element. DOM content, meaning the document object model that represents the page's structure, can be extracted and its elements queried. Console logs can be watched in real time.

Spelling varies among the tool names. Four use underscores (`list_tabs`, `tab_detail`, `console_logs`, `new_tab`), `elementsFromPoint` uses camel case, and the other sixteen are single lowercase words.